No opt-in is needed before a supported Claude model can return a declined request on Claude Platform. The safety checks behind that outcome are always on, in Managed Agents as well as in the Messages API, so applications need to detect it. What varies is the set of models and the status, available or beta, depending on the API. The feature is called classifier refusals.